During a corporate training workshop, announcements go out to attendees who have moved into side sessions. Hannah, a contractor coding the web client, has to display those announcements and also react when the state of the side sessions changes. The Zoom Video SDK for Web has one subsession event for each job:

```typescript
client.on('subsession-broadcast-message', (payload: {
  message: string;
}) => {});

client.on('subsession-state-change', (payload: {
  status: SubsessionStatus;
}) => {});
```

`subsession-broadcast-message` fires when a broadcast message is received, and its payload holds only the `message` string. `subsession-state-change` fires when the subsession state changes. Although the event name says "state", the payload field is called `status`, and its type is `SubsessionStatus`. Both signatures are in the events reference of the Zoom plugin for Claude.